**Q: I thought every Sign in with Claude app had to pass Anthropic's review. Is there really no way around it for a staff-only dashboard?**

There is. An OAuth app meant for members of your Claude Console organization needs no review. Open the app's **Settings** tab, select your organization under **Who can link**, and save. The status changes to **Active**, but here that covers members only, and nobody outside the organization can sign in.

Consider whether the audience might grow. If you later open the app to other people, your members can be stopped from signing in until Anthropic approves it. Sign in with Claude is in beta, so this behavior can change.